OpenReplay's plugin for Claude lets users build interactive cards from their OpenReplay data. The plugin's Claude Marketplace listing names five uses for the cards: tracking trends, exploring web analytics, mapping user journeys, catching drop-offs with funnels, and monitoring. The monitoring use covers three things, which are web vitals, errors and slow queries.